**Rule for counting the SDK's `anthropic.messages.create` span**

`anthropic.messages.create` with the kind `CLIENT` is the OpenTelemetry span that the Anthropic SDK emits for a request that creates a message. It counts toward a token total under one condition: the request has no spans from the Claude API. In that case, add its `gen_ai.usage.input_tokens` and `gen_ai.usage.output_tokens`. If the API compacted the request's context, also add `anthropic.usage.compaction.input_tokens` and `anthropic.usage.compaction.output_tokens` from the same span.